A managing director asks for a deal workbook with professional formatting and shaded headers, and his assistant wants to know which shades Claude will use and whether the firm's own palette is allowed.

In the datapack-builder skill of Anthropic's Investment Banking plugin, fill colors (cell backgrounds) are optional, and the default is white or no fill. When the user requests colors or professional formatting, the standard scheme is:

- **Section headers:** dark blue (RGB 68,114,196) background with white text
- **Sub-headers and column headers:** light blue (RGB 217,225,242) background with black text
- **Input cells:** light green/cream (RGB 226,239,218) background with blue text
- **Calculated cells:** white background with black text

His request for professional formatting brings this scheme into play. Users can override it with custom brand colors, so the firm's palette is allowed if he specifies it.